**Q: How fast does Bubble claim someone can ship a Claude-based product on its platform?**

A: Hours, according to Theo Goldberg, Partnerships Lead at Bubble, the no-code AI app development platform. In Bubble's Claude case study he said, "A Bubble user can connect to the Anthropic API, design a full conversational UI, and ship a Claude-powered product in hours rather than weeks." A conversational UI is an interface that people use by chatting. The timeframe is Goldberg's own claim about what Bubble users can do. He added that "The compound effect across six million builders is what excites us most."